The field `schedule.upcoming_runs_at` on a Claude Managed Agents scheduled deployment (beta) holds the next fire times exactly as the cron schedule defines them, so reading it right after creation confirms the schedule was set correctly. Actual execution differs slightly. To distribute load, jitter is applied: up to 15 percent of the interval between runs, with a minimum of 5 seconds and a maximum of 9 minutes.